**I'm halfway through a Claude Code session in my terminal and have to step out. Do I need to restart it to pick it up on my phone?**

No restart is needed. Remote Control lets the Claude mobile app drive a session that runs on your computer, and you can switch it on inside the session you already have open:

```text
/remote-control
```

To start a session on your computer for this purpose, run this in the terminal:

```bash
claude remote-control
```

Then connect from the phone in one of two ways: scan the QR code that the terminal can display, or open the Claude app, tap **Code**, and select the session from the list. Leave the computer on with Claude Code running.